A design Skill for Claude is a packaged set of instructions that governs how Claude approaches visual work. It can direct Claude to start with a functional version and then elevate it, and to question every choice of typography, color, layout and spacing. It can also point Claude to professional references: Stripe, Linear, Apple, Bauhaus and Swiss design. The Skill can keep that process out of view, so the user sees only the polished result unless they specifically ask to see the design thinking.